### Fields of `user.tool_confirmation` and `user.custom_tool_result`

`user.tool_confirmation` is a Claude Managed Agents client event with three fields: `type`, `tool_use_id` and `result`, where `result` is `"allow"` or `"deny"`. `user.custom_tool_result` also has three: `type`, `custom_tool_use_id` and `content`. When both answer the same custom tool call, their differently named ID fields hold an identical value, the `id` of the `agent.custom_tool_use` event. As Python dictionaries:

```python
{"type": "user.tool_confirmation", "tool_use_id": "sevt_abc123", "result": "allow"}

{"type": "user.custom_tool_result", "custom_tool_use_id": "sevt_abc123",
 "content": [{"type": "text", "text": "All 42 tests passed."}]}
```